**Worked example: reporting the ROI of Claude Code on a legacy migration**

Consider a hypothetical engineering manager whose team uses Claude Code to move off a legacy codebase while also bringing on new hires. The manager must report ROI (return on investment) and draws on Anthropic's guide "Scaling agentic coding across your organization."

The manager first decides not to rest the report on lines of code alone. Anthropic's guide calls that figure notoriously spotty and notes that teams are finding quantitative and qualitative ways beyond it to quantify the impact of agentic coding.

Two of the guide's measures suit this team's situation. Migration acceleration is the reduced time needed to migrate from legacy codebases to modern systems, so it applies to the project itself. Onboarding speed concerns the time to productivity for new hires, so it applies to the recent arrivals.

For usage data, the manager opens Activity Metrics, the productivity metrics tracking that comes built into Claude Code. Its insights include lines of code accepted, suggestion accept rate, activity trends, spend tracking and team insights. Team insights supplies the view of individual developers, with figures that include average daily spend and lines per day.

For the headline of the report, the manager follows the guide's closing suggestion that the simplest metric might be the most compelling. The guide's own example shows the shape: "This task used to take our team a week. Now one engineer completes it in half a day." The manager writes a sentence in that form using the team's real before-and-after durations for a migration task.